**I'm a 1L and honestly I blank a lot when someone quizzes me. What happens in the claude-for-legal cold-call practice if I get something wrong or just freeze up?**

You get a smaller question instead of the solution. In the Law Student plugin of Anthropic's claude-for-legal repository, the `cold-call-prep` skill tells Claude not to give the answer when a student responds incorrectly during the drill. Claude is to ask a narrowing question, such as "What facts does the court rely on?", and walk the student to the answer from there. For a student who is stuck, the instruction is to narrow further by stepping back to something more basic. The skill's example is: "Before we go to the holding — what's the procedural posture?"